Denise directs a small nonprofit that helps people find work after prison. Her plan for a new reentry program lives in a notebook, two slide decks and a half-finished budget, and a foundation wants to see how the pieces add up to results.

Claude can turn that material into a program design toolkit, delivered as an Excel workbook with several sheets. Each sheet is usable as a standalone tool, and the sheets also connect into one integrated framework, so the workbook serves as a complete planning resource. Denise describes her participants, activities and target outcomes in a Claude conversation and asks for the toolkit in Excel, naming the sheets she wants. The result guides implementation and helps her demonstrate impact to funders. The same approach suits apprenticeship pipelines and skills training for career changers.